# Who enforces what: the Claude API and your application in an async tool loop

Async tools on the Claude API, which need a model that supports them, let a slow custom tool call stay open while Claude carries on. The application first answers with a running result and delivers the output later. Several controls that look like API guarantees actually belong to the application.

The wait tool is how Claude waits for such a result, instead of checking again and again or ending its turn with nothing to say. The application declares it in `tools`:

```json
{ "type": "wait_20261101", "name": "wait", "max_wait_seconds": 600 }
```

Claude's call arrives with a `stop_reason` of `tool_use`, like a call to any tool that the application runs:

```json
{ "type": "tool_use", "id": "toolu_02", "name": "wait", "input": { "timeout_seconds": 120 } }
```

| Control | The API's part | The application's part |
| --- | --- | --- |
| `max_wait_seconds` | Tells Claude the value, without enforcing it | Applies the limit |
| `timeout_seconds` (optional, set by Claude for one wait) | Doesn't act on it | Uses the smaller of the two values, 120 seconds here |
| Neither value set | No limit exists | Should consider a limit of its own |
| A call that never finishes | The limit covers one wait, and Claude can call `wait` again | Ends the call to give up on it |
| Approval before a risky tool | Claude can call a deploy or a payment while another call is running, before an approval or check has passed | Enforces the approval or check in code |

The chosen limit also affects caching: a wait that outlasts the cache's lifetime loses the cache.